**A Move Abroad, Stage by Stage, with the Basic Docs Plugin**

Basic Docs, a plugin on the Claude marketplace, has components that apply at different points in a remote worker's move to another country. The stages below arrange them in a plausible sequence, with each component described as its listing describes it.

**Stage 1: early questions.** Before any form is involved, a person can ask Claude what a visa asks for. This is one of the plugin's uses beyond filling out government forms, alongside making an invoice or a résumé.

**Stage 2: choosing a country.** For a digital nomad visa, basicdocs-digital-nomad-visa takes the remote worker's income as its starting point. It covers the countries that this income reaches, then one chosen country, then that country's documents and forms. Everything is given in the government's own words and in the order in which it should be done.

**Stage 3: filling out forms.** The basicdocs-forms component finds the form for a task and fills it out from the chat. Its coverage extends past the United States to forms of Germany and other countries. The American forms it names are the W-9, the I-9, the USCIS forms I-130 and N-400, and the DS-11, which is the U.S. passport application.

**Stage 4: after arrival.** The first steps after moving to a country or a city are the subject of basicdocs-moving. It presents them in order and draws each from the agency's own page:

1. Registering an address
2. The tax number
3. Health insurance
4. The residence permit